AGPL's phrase "interacts over a network," GPL-3.0's term "conveying," and the scope of linking under the LGPL are contested points in deciding whether copyleft obligations are triggered. Where an analysis depends on a question like these, Claude is directed to lay out the factors on both sides and mark the issue for an attorney to review. Anthropic gives this direction in `oss-review`, the open source compliance skill of the `ip-legal` plugin in claude-for-legal.